**I signed in to Claude's Microsoft 365 connector with my Hotmail address. Can I ask it to find a planning document in SharePoint and then schedule a meeting?**

The SharePoint part won't work. Requests that name SharePoint or Teams, such as "Find the Q4 strategic planning document in SharePoint" or "What discussions happened in Teams about the marketing campaign?", need a work or school account, and Hotmail is a personal account.

Scheduling depends on write actions, the connector's ability to change things. Drafting a reply to an email and scheduling a 30-minute sync both need them. A personal account has write actions in Outlook and OneDrive once connected, while administrators control them for work or school accounts. Without write actions, Claude can still read and search.